A proposal claim that gives dates, counts, and measured outcomes scores higher than a vague claim of "extensive experience." One illustration replaces that vague phrase with a start year of 2019, 380 students served annually, four school districts, and 71% advancing two grade levels in reading within twelve months. The comparison appears under the instruction "Be specific" in the drafting reference of Anthropic's grant-rfp-writer skill (Small Business plugin), which holds that sourced numbers always beat adjectives.